**Q: Narration costs with Video Creation Skills: I assume it picks a paid voice and bills me automatically?**

No. The default in the Video Creation Skills plugin for Claude is a free local voice, and that is what narrates your videos unless you agree to something else. Paid voices are an option with a condition attached: the plugin uses them only after you approve the cost. Its listing on the Claude plugin marketplace puts it this way: "voices with a free local voice by default (paid voices only after you approve the cost)". If you never approve a cost, no paid voice is used.